# Flashcards: Claude Haiku 5.5 migration recall

**Card 1. Which ID calls Claude Haiku 5.5 on Amazon Bedrock's `bedrock-runtime` endpoint?**
`global.anthropic.claude-haiku-5-5`. It succeeds `global.anthropic.claude-haiku-4-5-20251001-v1:0`.

**Card 2. Is `global.` mandatory in those two IDs?**
No. On `bedrock-runtime`, Claude Haiku 4.5 and Claude Haiku 5.5 each accept a regional prefix in that position.

**Card 3. A config file contains `claude-haiku-4-5@20251001`. Which platform is it for, and what replaces it?**
The `@` form belongs to Claude Models on Google Cloud (Google managed). The Anthropic managed option uses `claude-haiku-4-5-20251001`. Either one is replaced by `claude-haiku-5-5`.

**Card 4. What does `claude-haiku-4-5` turn into on Microsoft Foundry? On Claude Platform on AWS?**
`claude-haiku-5-5` on both.

**Card 5. You want Claude to report migration risks and leave your files alone. What do you type?**

```text
/claude-api list what breaks moving to claude-haiku-5-5. Don't edit code.
```

**Card 6. And to have Claude carry out the migration on an existing project?**

```text
/claude-api migrate this project to claude-haiku-5-5
```

**Card 7. Can Messages API code on Claude Haiku 3.5 skip the changes listed for Claude Haiku 4.5?**
No. Code starting from Claude Haiku 3.5 or Claude Haiku 3 makes every one of those changes and then some additional ones.

**Card 8. Name the two stop reasons that code from Claude Haiku 3.5 or earlier must handle on Claude Haiku 5.5.**
`refusal` and `model_context_window_exceeded`. A stop reason is the response's `stop_reason` value, which tells why generation ended. The same migration also calls for reviewing the prompts.